**So once Claude finds a way to connect my tool, it checks with me before starting, right?**

Right. The build-connector skill in Anthropic's small-business plugin tells Claude to report what discovery found, and what it means in time, before building anything. The format is cost, effort and blocker in three lines, which the discovery guide says is enough for the owner to decide. Its sample report says the tool is on Zapier with searches that cover the need, then continues:

```
One thing: at your volume this lands on Zapier's paid tier. Worth knowing
before we build.

Setup is about twenty minutes on your side. Want me to walk you through it?
```